An engineer on a warehouse-inventory assistant has her own encryption key and wants a Claude workspace to use it. She is choosing setup steps by the cloud that hosts the key, which is the wrong thing to look at.

With the Anthropic Terraform provider, the attachment method follows the platform that the provider block uses. Where the key lives doesn't decide it. She should check which platform her provider block uses: the Claude API, Claude Platform on AWS, or Claude Models on Google Cloud (Anthropic managed). Each has its own steps built around the `anthropic_external_key` resource.

One step comes first on all three platforms: she must grant Anthropic access to the key before attaching it to the workspace. It's worth confirming that the key is the right one, because an attached key can't be detached or replaced.